The optimized configuration described in the infrastructure README of anthropics/riv2025-long-horizon-coding-agent-demo uses 1 vCPU, 4 GB of memory and Spot instances. The README estimated its total at about $53 per month. ECS Fargate Spot accounted for ~$35 and EFS (50 GB) for ~$15. Backup came to ~$2, CloudWatch Logs with 3-day retention to ~$1, and Secrets Manager to ~$0.40. These numbers belong to a repository that is archived and no longer maintained.